**Q: I run a small social channel and assumed OpenArt was only meant for film studios. Am I outside its audience?**

No, you're inside it. OpenArt is an AI video agent platform, and its Claude Marketplace listing names three groups that it is built for. The first is advertising and marketing teams, the second is film and TV studios, and the third is social media creators. Studios are one part of the intended audience, and someone producing content for a social channel falls under the third group.